**Reaching product analytics from an AI coding tool**

Developers who keep analytics, feature flags, experiments, error tracking and insights in PostHog can work with all five directly from Claude Code. The piece that makes this link is a plugin that connects Claude Code to the user's PostHog analytics platform. It appears in the Claude plugin marketplace on claude.com under the name PostHog.